# Memo to a new teammate: our self-hosted Claude Managed Agents test box

You asked three things about the Docker Compose setup of self-hosted Claude Managed Agents: how to get the software, what is running, and whether customers can be pointed at it.

**Getting access.** Both the product and the release archive download are requested through the Anthropic account team. If a Claude Console organization you belong to has already been granted access, sign in to the Claude Console at https://platform.claude.com and switch to that organization.

**What is running.** Everything sits on one machine. Compose starts the server, a PostgreSQL database for it, and a set of workers. Each session runs in a sandbox container that it shares with no other session.

**Whether customers can use it.** They can't, because the Compose stack is meant for development and not for production. Its traffic is plain HTTP. By default, port 8400 is published only on `127.0.0.1`, the Docker host's loopback address, but that limit has an exception: with some Docker Engine releases older than 28.3.3, other machines on the host's local network can also reach the port. Check which release the box runs.

Keep in mind as well that agent tools execute in containers on that same host. Please don't copy anything onto the box that you would need to protect.

**When we go live.** The release includes two Helm charts, and deploying those on Kubernetes is what Anthropic recommends for production. Plan the customer-facing deployment around the charts and leave the Compose box for development.